A newly hired IT administrator at a logistics firm was asked how many "workspaces" the company would get once it signed with Anthropic, and she wasn't sure what the basic container even was. In Claude Enterprise, that container is the organization: the boundary drawn around members, groups, settings, and data. Every contract a company signs with Anthropic creates at least one organization. The word has a narrow meaning here. "Organization" refers to the boundary inside Claude, while the employer itself is simply the company. Her firm had one contract, so it would start with at least one organization. Whether it needed more depended on three things: separate contracts per business unit, identity providers that couldn't share a sign-in, or a required wall between units' data.